Amendment A1 was a migration rule in the run1-toml dogfood of Anthropic's code-migration-kit-with-claude-code, which moved toml 0.10.2 from Python to TypeScript. It concerned the InlineTableDict sentinel, found at encoder.py:227. At the time of the stress-test file selection, A1 was the newest and least-tested rule, and the fact that encoder.py exercised it was one of the reasons that file was chosen.